Of the prebuilt workers for self-hosted sandboxes in Claude Managed Agents (beta), the SDK worker is the one that can serve custom tools, meaning tools your own code runs. The `ant` CLI worker cannot do this job, as it offers no mechanism for registering a custom tool's implementation. When you follow the sandbox-per-session pattern, run the SDK worker inside the sandbox.